Organization instructions on Claude Team and Enterprise plans should be tested after an owner saves them. The test begins with a new conversation, where the owner checks that Claude is following what was written. Trying several different types of questions confirms that the instructions work across a range of topics. Saved changes may take up to an hour to take effect across Claude products.